`CMA_MCP__ALLOWED_HOSTNAMES`, together with the `mcp` lists, is edited in the old release when self-hosted Claude Managed Agents with workload authorization grants (beta) is rolled back. Two kinds of host are excluded. The first is the host of each `wag` credential, for example `mcp.example.com` for a credential at `https://mcp.example.com/tickets`. The second is the host of each authorization server. On a release with grants, they return only after the credentials are repaired.